Claude can change QuickBooks data with no approval prompt for each change if the user has picked "Always allow" or "Allow for all scheduled runs," or is working in Auto or Skip mode. Actions that send or delete items are among those for which "Always allow" is offered, and Owners and Primary Owners on Team and Enterprise plans are able to limit that option. These rules govern approvals in the Intuit QuickBooks plugin for Claude, which is offered in the United States.